# Server-side fallback on the Claude API: the basics

Server-side fallback lets the API retry a refused request on another model. It is a beta feature, offered on the Claude API and on Claude Models on Google Cloud (Anthropic managed). A developer uses it by adding the `fallbacks` field to a `beta/messages/create` request and sending the beta header `server-side-fallback-2026-07-01`. These models support it: `claude-fable-5-2`, `claude-mythos-5-2`, `claude-fable-5-1`, `claude-mythos-5-1`, `claude-fable-5`, `claude-opus-5-6`, `claude-opus-5-5`, `claude-opus-5`, `claude-sonnet-5-6` and `claude-sonnet-5-5`.

One event starts a fallback: a refusal from a safety classifier. The header by itself does nothing, so a request that omits `fallbacks` never moves to another model. The field's reach is a single request. If one of your tools makes its own model call, that call isn't covered.

The shortest form of the field turns on default routing:

```json
{ "fallbacks": "default" }
```

Under default routing, the category of the refusal determines which model runs next. Anthropic defines this routing for each model and may change it. Because `"default"` has no entry that could hold options, a developer who needs to control a fallback model's settings names the models in a list instead.

Default routing goes one level deep. When the selected model declines as well, the response is that second refusal. The original refusal stands in three cases: its category has no recommended model, its category is excluded from server-side fallback, or no model remains after the API drops the ones that you can't access. That drop raises no error. A requested model that has no fallback models simply handles the request alone.